# Code review: a shell script that lists plugin marketplaces

A teammate at a Claude Enterprise organization, the only kind of organization that can use the Claude Plugins API, submitted this call as a complete inventory of plugin marketplaces:

```bash
curl https://api.anthropic.com/v1/organizations/plugin_marketplaces \
    -H "Authorization: Bearer $ANTHROPIC_API_KEY"
```

**Comment 1: a required header is absent.** The `anthropic-beta: ce-plugins-2026-09-01` header is optional for List Plugin Marketplaces, so dropping it is fine. A request without it, however, must send `anthropic-version`, and this one sends neither. The corrected minimal call still needs no body and no query parameters:

```bash
curl https://api.anthropic.com/v1/organizations/plugin_marketplaces \
    -H 'anthropic-version: 2026-10-21' \
    -H "Authorization: Bearer $ANTHROPIC_API_KEY"
```

**Comment 2: one request may not be the whole inventory.** A 200 response has two top-level fields. `data` is the array of plugin marketplace objects, and `next_page` is a pagination token or null. A page holds 20 items unless `limit` sets another size from 1 to 1000. The script has to read `next_page` and, when it contains a token, send that token back as the `page` query parameter:

```bash
curl 'https://api.anthropic.com/v1/organizations/plugin_marketplaces?page=page_MjAyNi0wOS0xNlQxNDowNTowOVo' \
    -H 'anthropic-version: 2026-10-21' \
    -H "Authorization: Bearer $ANTHROPIC_API_KEY"
```

The names differ on the two sides: the response calls the token `next_page`, while the request calls it `page`.

**Comment 3: mind the shared limit when looping.** All Plugins API `GET` and validation requests share 300 requests per minute for the organization the key was created in, or for the parent organization if the key has no organization of its own.